**Q: New skill version on the Claude API: JSON body?**

No. The beta Create Skill Version endpoint (`POST /v1/skills/{skill_id}/versions`) takes a form-data body, sent with `Content-Type: multipart/form-data`. The skill's files go in a parameter named `files[]`, which is an array of files. The square brackets are part of the name. In curl, the `-F` flag supplies the form field:

```bash
curl https://api.anthropic.com/v1/skills/$SKILL_ID/versions \
    -H 'Content-Type: multipart/form-data' \
    -H 'anthropic-version: 2026-10-21' \
    -H "Authorization: Bearer $ANTHROPIC_API_KEY" \
    -F 'files[]=@/path/to/file'
```

Everything you upload in `files[]` must be in one top-level directory, and that directory must have a SKILL.md file at its root.